A data analyst at a retailer pulls her organization's Claude integrations into a notebook and gets exactly 20 rows, although she knows that there are more.

She received only the first page from List Connectors in the Claude API (`GET /v1/organizations/connectors`), which lists Connectors, the remote MCP servers an organization has added. A successful (200) response is a JSON object with two top-level fields. `data` is the array of connector objects, and `next_page` is a token, or null, that she passes as the `page` query parameter to get the next page. The cursor is opaque, so she sends it back unchanged. The `limit` parameter sets the page size: 20 by default, at most 100.

Every request needs `anthropic-beta: ce-connectors-2026-09-16`. The Connectors API is in beta for Claude Enterprise organizations only, not Claude Platform (Claude Console) organizations or those with HIPAA readiness enabled.